# Troubleshooting: Claude delegates trivial steps to subagents

**What you see.** Logs from a coding agent show Claude launching a subagent, meaning a specialized helper agent exposed as a tool, just to find where a function is called. One direct grep call would have been faster and sufficient.

**Which models do this.** Claude Opus 4.6 has a strong tendency to use subagents and may spawn them where a simpler, direct approach would do. Code exploration in place of grep is a typical case. Claude Opus 5 also hands work to subagents more readily than the models before it.

**Why nothing in your prompt asked for it.** Claude's latest models handle subagent orchestration natively. They recognize tasks that would benefit from delegation and delegate proactively, with no instruction required. The usual setup relies on this: provide well-defined subagent tools, describe them in the tool definitions, and let Claude decide. Overuse is the thing to watch for in that setup.

**Fix.** Tell Claude explicitly when subagents are and aren't warranted. Anthropic's sample wording is:

```text
Use subagents when tasks can run in parallel, require isolated context, or involve
independent workstreams that don't need to share state. For simple tasks, sequential
operations, single-file edits, or tasks where you need to maintain context across steps,
work directly rather than delegating.
```

**How the guidance sorts common coding steps.**

- Locating a symbol is a simple task, so Claude works directly.
- Changing one file is a single-file edit, so Claude works directly.
- Running a migration and then fixing what it breaks is sequential and depends on carried context, so Claude works directly.
- Reviewing several unrelated services at once is parallel, independent work, so subagents are appropriate.